**How to choose where an approval check goes in a Ruby or C# Claude agent**

A manual loop is the recommended home for human approval on the Claude API. Teams that stay on the SDK tool runner (beta) have two possible places for the check.

The first place is inside the tool's run function, which returns a "user declined" result and does no work. Every SDK with a runner supports this. The second is the loop itself, through a take-over: read the tool call in the yielded message, then send that assistant message and a `tool_result` for each call on your own. A take-over is able to block the function in Ruby, PHP, Java and TypeScript. In C# and Python the function executes afterward anyway, and in Go the option doesn't exist.

**Ruby: either place works**

1. Iterate with `each_message` and inspect the calls.
2. To deny, build `tool_results` with one entry per call and feed both messages from inside that block:

```ruby
runner.feed_messages({ role: "assistant", content: message.content }, { role: "user", content: tool_results })
```

3. Keep a count of denied turns and stop at a limit that you pick. `max_iterations` ignores turns that were taken over, so it will not bound repeated denials.

**C#: only the tool function works**

1. Don't rely on `runner.PushMessages(...)` as a gate. The tool function runs despite it.
2. Ask for approval at the start of the tool's `Run` method.
3. On refusal, return a "user declined" result, and the runner sends it to Claude like any other tool result.